**Q: I'm writing my first remote MCP server. If a request shows up with a bearer token from my login provider, can I assume it's fine and run the tool?**

Not yet. In Model Context Protocol (MCP) authorization over HTTP, your server is an OAuth resource server, which means it validates access tokens but doesn't issue them. Before it processes the request, it makes two checks. It validates the token, and it confirms that the token was issued for this particular server. A token that your provider issued for a different service has to be rejected.

When the token is invalid or has expired, answer with a `401`. A valid token that is only missing a scope is a different case, and your server should return `403 Forbidden` for it.